**One of our Claude Enterprise analysts is in two groups with different custom roles. One role allows Claude Opus, the other doesn't. The stricter role wins, I assume?**

It's the opposite. Model access across custom roles is additive: a member in several groups with different custom roles gets every model that any of those roles grants. Your analyst will have Claude Opus because one role includes it. The one condition is that the model must be enabled org-wide, since no role can provide a model the organization has disabled. To keep a model away from a member on Custom roles, none of their roles can grant it.